Converting a cached tool list to on-demand loading can break a Claude API request that used to work. If the tool that carries the prompt cache breakpoint is among those now marked for deferral, the API answers with a 400 error. The conflict is between `cache_control` and `defer_loading: true`, which cannot share a tool definition. With the tool search tool, the fix is to move `cache_control` to a tool that is not deferred.